**Sentiment labeling, three allowed values. Prefill is out on my model. What are the options?**

There are two. Prefill (a partial assistant message that Claude continues) returns a 400 error on the last assistant turn for Claude 4.6 and later models and Claude Mythos Preview, so a classification task needs a different constraint.

One option is a tool. Define a tool with an enum field, which is a field limited to a fixed list of values, and put your valid labels in it: positive, negative, and neutral, for example.

The other is structured outputs, the Claude Platform feature designed to make responses follow a given schema.

Both are recommended replacements for a classification prefill on the Claude API, so pick one and remove the partial assistant message from the end of the conversation.